**Does exit status `0` from `axt-verify` mean that every Access Transparency event was proven?**

It means only that nothing failed. Not-logged events are reported without failing the run, and so are pending events in `run`.

A not-logged event is one served without `transparency_log_leaf_index`, its position in the transparency log (in beta). That is expected in two situations: your organization was not enrolled in Access Transparency at the time, or the event was recorded before your organization's log was created. An index-less event dated after the log's creation, within a period when you were enrolled, is not expected. The exit status will not flag it, so review the not-logged list in the run's summary or in the `--json` output.